# Worked example: replacing a key in the `eu` region

A team uses Claude on Google Cloud's Agent Platform and has replaced the customer-managed encryption key for one region of a Claude API user profile. They read the profile's Google-managed data controls, a beta feature, and look at the `cmek` field. The IDs below are placeholders for real External Key IDs, which begin with `ekey_`, and the `status` map is shortened to one region.

```json
{
  "type": "enabled",
  "external_key_ids": { "eu": "ekey_new" },
  "retired_keys": [],
  "status": {
    "eu": {
      "type": "pending",
      "effective_external_key_id": "ekey_old",
      "error": null
    }
  }
}
```

First, `external_key_ids` shows what is configured. It lists `eu` alone because regions with no key are left out of that map. The `status` map has a different rule: a region may be missing when the organization is not offered it.

Second, `effective_external_key_id` shows what the region applies at this moment. It still names `ekey_old`, since a region keeps the previous key while its replacement is `pending` or `failed`. If `eu` applied no key at all, the value would be `null`.

Third, the `null` in `error` tells the team that no validation attempt has failed so far. After a failed attempt, a `pending` status would carry the reason for the latest failure in that field.

Suppose a later read shows `type: "failed"`. The region has then stopped retrying before `ekey_new` passed validation, `error` states why the region cannot use it, and the effective key remains `ekey_old`. The team restarts validation by sending `eu` a key again, and `ekey_new` itself is an acceptable choice.